**How one Messages request is written inside a batch**

A single entry in a Claude message batch carries two kinds of information: what to send to the model, and a label for the entry. In the batch processing tutorial that the Claude Cookbook published on October 8, 2024, written in Python for the Message Batches API, the model ID, the token limit and the conversation (`model`, `max_tokens`, `messages`) are nested together rather than placed at the top level. They go under the key `params`, while the label is a string under the key `custom_id`.

```python
{
    "custom_id": "question-2",
    "params": {
        "model": "claude-sonnet-5-5",
        "max_tokens": 1024,
        "messages": [{"role": "user", "content": "What is a pick and roll in basketball?"}],
    },
}
```